Applying GraalVM to a Gradle project is a notoriously complex task, and an Anthropic customer case study cited it as the kind of scenario where Claude, version unspecified, excelled in agentic workflows. Those workflows were one of three uses listed, beside generating documentation for code and carrying out user-driven refactoring. The development tool suite into which Claude was integrated for all three belongs to JetBrains.